Hannah, a document specialist at a contract research firm, is checking a generated protocol and needs to know whether its list of sections may be paraphrased or must match the layout word for word.

It must match. In Anthropic's `anthropics/healthcare` repository, the clinical-trial-protocol skill for Claude Code has a Step 2 subskill, Clinical Protocol Foundation, that marks this instruction as critical: Claude is to extract the exact Table of Contents structure from the template (lines 188-368) and include it verbatim in the generated protocol, after the title page. The prescribed contents open like this:

```
STATEMENT OF COMPLIANCE

1 PROTOCOL SUMMARY
   1.1 Synopsis
   1.2 Schema
   1.3 Schedule of Activities (SoA)
```

Hannah therefore checks that the Statement of Compliance comes first and that the headings follow the template unchanged.